**Q: Our app already has `phone:write`, so it can create Zoom call queues and shared line groups, right?**

Not according to the Zoom plugin's classic scopes reference in `anthropics/knowledge-work-plugins`. It associates those call-handling group APIs with `phone:write:admin`, and they are absent from the `phone:write` list. Under the admin scope you find "Create a call queue", "Add members to a call queue" and "Assign numbers to a call queue", along with the APIs to create, update and delete a shared line group. The admin-only entries also include managing monitoring groups and call pickup group members, "Add a call handling setting", "Update a call handling setting" and "Update an auto receptionist policy".